**Public by default: openness in MCP project communication**

The Model Context Protocol (MCP) project has a written communication policy that answers three questions: which channels exist, when a channel may be private, and where decisions are recorded. The policy was adopted by SEP-994. A SEP is a Specification Enhancement Proposal, and changing the policy takes a Process SEP. The MCP Code of Conduct governs every channel, public or private.

On the MCP Contributor Discord, a channel is public unless it falls under a listed exception. Some maintainer decision channels are read-only. Private channels admit only designated maintainers and Community Moderators, and they exist for three purposes alone:

1. Security incidents, meaning CVEs and protocol vulnerabilities.
2. People and Code of Conduct matters.
3. Coordination that needs an immediate or focused response from a limited audience.

A private channel is limited in time as well as in membership. It is a temporary incident room, and routine development does not belong in it. Matters that concern an individual contributor may remain private.

Being public does not turn a Discord channel into the project's record. Once a Discord conversation is heading toward a technical or governance decision, it must move to a GitHub Discussion. Every such decision is written up either in a Discussion carrying the `notes` label or on the pull request of the SEP concerned. A Core Maintainer outcome on a SEP is covered by the same rule.